An event-planning startup has separate agents for venues, catering and guest messages. It wants one lead agent that knows about all three and can pass tasks to them, and it expects to add more helpers later.

In Claude Managed Agents (beta), the list of agents that a lead agent can delegate to is called the roster. On the `multiagent_20261001` type, it is written in the `subagents` member of the lead agent's `multiagent` block:

```text
subagents: {"type": "enabled", "predefined_agents": [...]}
```

The venue, catering and messaging agents go into `predefined_agents`. The list holds up to 20 agents, which leaves the startup room for 17 more. It is also optional, so an agent on this type with default settings can be created with no roster entries. On Amazon Bedrock, `multiagent` takes only the older `coordinator` type.